**Phase 1 (Mine) of the On-Call Kit**

Mine is the setup phase of Anthropic's On-Call Kit (anthropics/oncall-kit) in which Claude reads the last 30–90 days of resolved incidents, drawing on pager history, alert-channel threads and postmortems. Claude clusters the incidents into failure classes and drafts one reference file per class in `skills/triage/references/*.md`. It also seeds `lessons.md` and proposes a routing tree in `ONCALL.md`, built from CODEOWNERS plus who actually responded. At the gate, a human reviews every draft, and low-confidence entries stay marked.